Nuisance callers keep reaching the front desks of a tutoring chain, and the operations director also wants to decide which countries staff can dial. The centers are Zoom sub accounts managed by one app.

That app can use `phone:master`, the classic Zoom OAuth scope for viewing and managing all sub accounts' Zoom Phone information. The scopes reference in the Zoom plugin for Claude (anthropics/knowledge-work-plugins) associates it with "Create a blocked list", "List blocked lists" and APIs to list and delete an extension's inbound block rules.

Outbound dialing is handled by "Update account level outbound calling countries or regions", "Update user level outbound calling countries or regions", and exception rule APIs at user, site and common area level. The scope also covers customized outbound caller ID numbers, monitoring groups, phone roles (such as "Update a phone role"), "Update account policy" and "Update user policy".